**Opposite rhythms, same setting**

One studio ships two Claude products: an agent that fixes failing builds with turns seconds apart, and a beekeeping advisor whose users inspect hives and reply hours later. The team assumes they need different prompt cache durations.

On any Claude model, both fit the 5-minute default. With no pauses, the 1-hour duration only adds its higher write price (2x the input price instead of 1.25x). In Anthropic's measurements the default cost about 19% less on Claude Sonnet 5.5 and about 15% to 18% less on Claude Opus 5.5.

The advisor qualifies if about 60% or more of its pauses longer than 5 minutes also run past an hour. A gap over an hour expires both durations, and the 1-hour setting then re-writes the cached prefix at its higher price.